Refresh tokens issued to a Sign in with Claude (beta) app are not revoked when the app is switched to RS256. The switch does apply to refreshes, just as it applies to sign-ins, but the `sub` value in the ID token does not change. The move can be undone: in the Claude Console, set **ID token signing algorithm** to **ES256** to return the app to ES256 signatures.